A loop that pages through a Workspace's members with the Claude API needs a signal for when to stop. Each response from the beta List Workspace Members endpoint (`GET /v1/organizations/workspaces/{workspace_id}/members`) includes a true-or-false value reporting if additional results remain in the requested page direction. That value is the top-level field `has_more`; while it is `true`, there are more results to request in that direction.